**The long-request error vanished after I set `timeout`**

*Strange one with the Anthropic TypeScript SDK: my non-streaming call with a big `max_tokens` used to be refused right away. I added a `timeout` for unrelated reasons and now it gets sent. Are those connected?*

They are. `@anthropic-ai/sdk` checks non-streaming Messages requests for length: when `max_tokens` exceeds 21,333, its time estimate passes 10 minutes, so it throws `AnthropicError` and sends nothing. Setting `timeout` switches that check off. Any value does it, whether set on the client or on the request.

Treat this as a last resort, because some networks drop idle connections during long waits. Streaming is the recommended fix: call `client.messages.stream()` and then `finalMessage()`. Lowering `max_tokens` to 21,333 or less also avoids the error.